**How should I sandbox the browser when I use the browser toolset in the Claude Python SDK?**

Give every session its own dedicated, minimal-privilege container or VM. This guidance holds for the browser toolset (in beta) in both the Python and TypeScript SDKs, where Claude operates a browser through a driver that you supply.

Inside that container or VM:

- Run the browser as a non-root user.
- Make the root filesystem read-only where the browser allows it.
- Mount nothing from the host except the upload and download directories you configured, if you configured any.
- Leave credentials out of the environment.
- Begin with a fresh browser profile.
- Share no filesystem with any other tool that Claude can call.